**"Revoke an unused certificate"**

"Revoke an unused certificate" is the Claude Enterprise MCP tunnel procedure for retiring a certificate authority (CA), and its precondition is having established that no install uses that CA. The effect of revocation is instant: any install still on the CA has its requests fail. They keep failing until an Owner (Owner or Primary Owner) adds the CA again or you replace it. Use the procedure only when a step or fix directs you to it; research preview tunnels need release 3.0.0 or later.